An HR software team wants Claude to write an employee onboarding handbook and have it checked against a list of criteria. The developer looks for a place to put the criteria when creating the session.

Claude Managed Agents (beta) calls this an outcome: a description of the work plus a rubric that a separate grader scores. It isn't a session-create field, so `outcome`, `rubric` and `description` don't go on `sessions.create()`. The outcome always travels as a `user.define_outcome` event, shown here in the Python SDK:

```python
session = client.beta.sessions.create(
    agent=AGENT_ID,
    environment_id=ENVIRONMENT_ID,
    title="Onboarding handbook",
)

client.beta.sessions.events.send(
    session_id=session.id,
    events=[
        {
            "type": "user.define_outcome",
            "description": "Write an onboarding handbook for new hires",
            "rubric": RUBRIC,
        }
    ],
)
```

The agent starts working on receipt. For a single round trip, the same event can go in the session's `initial_events` array. More than one `user.define_outcome` in that array, or one without a `rubric`, rejects the whole create with a 400.